# File ownership in the Anthropic Python SDK

The GitHub repository anthropics/anthropic-sdk-python holds the official Python SDK for the Claude API, published on PyPI as `anthropic`. Its v1 line is built on `httpx2` and needs Python 3.10 or later, a floor set by `requires-python` in `pyproject.toml`. A code generator produces most of the SDK from the OpenAPI spec, and hand-written helpers, tool runners, credentials and middleware sit on top of that output.

The repository's CLAUDE.md, a guide for human and AI contributors, sorts the files by who writes them.

Three directories are hand-written: `src/anthropic/lib/`, `examples/` and `tests/lib/`. The generator never touches them.

The rest comes from the generator, with custom code mixed in. No marker comment identifies a generated file, and many such files contain hand-written methods, imports and whole blocks. That includes core modules such as `_client.py` and `_base_client.py`. A file's location therefore does not show who owns a particular line.

Some paths have a specific owner. `.stats.yml` and `.github/workflows` belong to the generator; CLAUDE.md says to avoid editing them, because the next codegen push rewrites them and a change tends to conflict. Release-please, which runs at release time, writes `src/anthropic/_version.py`, `.release-please-manifest.json` and `CHANGELOG.md`. It rewrites them in each release PR, so a manual edit is either overwritten or conflicts with it.

Finally, `src/anthropic/_vendor/` holds vendored code, meaning code copied in from an upstream project. CLAUDE.md says to re-copy it from upstream instead of editing it. Each vendored package has a `NOTICE.md` that lists any local changes, and those changes have to be carried over whenever the package is re-copied.